**Q: I've hosted a podcast on Riverside for a while, and I assumed hooking it up to Claude would just get me text help, like summaries. It can't touch the video or audio, can it?**

It can, according to the Riverside listing in the Claude marketplace. With the Riverside connector in place, Claude can find any moment across your episodes, cut clips, make edits, and clean up the audio. The listing also says Claude can add captions and branding. Writing tasks are part of it too, since Claude can draft show notes and social posts, and the last capability named is publishing to your channels.